**My understanding is that a protocol from the clinical-trial-protocol skill carries no regulatory weight on its own. Does the skill say so?**

It does, explicitly. The completion summary that the clinical-trial-protocol skill in Anthropic's anthropics/healthcare repository displays after assembling `waypoints/protocol_complete.md` states that the generated protocol does not constitute any of four things: regulatory approval or authorization, medical or clinical advice, a final study protocol, or a guarantee of regulatory success. The summary goes on to say that professional consultation with regulatory affairs specialists, clinical trial experts and biostatisticians is "STRONGLY RECOMMENDED" before proceeding with clinical study planning. The document is presented as a draft for planning and discussion only.